Rafael supervises the close at a craft brewery and approves what his junior accountant drafts with an AI assistant. He wants to know what he will receive at the end: only the debits and credits, or enough to judge them and get them into the accounting system.

The last step of the journal-entry skill in Anthropic's finance plugin tells Claude to deliver five outputs. The first is the formatted journal entry, and the second is the supporting calculations. The third is a comparison to the prior period entry of the same type, if one is available. The fourth is any items flagged for review or follow-up. The fifth is instructions for posting, either as a manual entry or in an upload format for the user's ERP. To get the comparison without a connected system, the junior accountant should supply the prior period entry. Qualified financial professionals should review entries before posting.